A 400 response that begins `To turn thinking off on this model, send "thinking": {"type": "between_tools"}` tells a Claude API developer both what went wrong and what the alternative does. It explains that, under the suggested type, the model skips thinking before it responds, while its brief notes between tool calls still return as thinking blocks. The model behind this message is Claude Sonnet 5.5, and the trigger is a request containing `{"type": "disabled"}`. Swap in `between_tools`, keeping effort at `high` or below.